Live answers from Anthropic team members in the chat were promised to attendees of a rebroadcast whose presentation was pre-recorded. The recording came from a 3 September session on tool integrations for Claude in Microsoft Foundry hosted on Azure. This rebroadcast was one claude.com listing of the webinar called "Claude in Microsoft Foundry: Tool Integrations in Practice."